Verisk and NBIM are named as financial services leaders in Anthropic's financial services guide to building autonomous AI agents. According to the guide, leaders like these two are using AI agents to help millions of customers at once, catch fraud before it happens, and turn weeks-long loan processes into same-day approvals. Anthropic offers this as evidence that teams using AI agents are already turning industry pain points into competitive advantages.